# Worked Example: A Finished Recording Reaches Its Handler

The Zoom plugin, a partner-built Claude plugin in Anthropic's knowledge-work-plugins repository, shows a JavaScript pattern for handling Zoom WebSocket events. An `eventHandlers` object maps event names to functions, and a single message listener picks the right one. This excerpt keeps only the recording entry:

```javascript
const eventHandlers = {
  'recording.completed': (payload) => {
    console.log(`Recording ready: ${payload.object.topic}`);
    downloadRecordings(payload.object.recording_files);
  }
};

ws.on('message', (data) => {
  const event = JSON.parse(data);
  const handler = eventHandlers[event.event];
  
  if (handler) {
    handler(event.payload);
  } else {
    console.log(`Unhandled event: ${event.event}`);
  }
});
```

Suppose the cloud recording of "Weekly Team Sync" finishes processing and becomes ready for download, the condition that triggers `recording.completed`. The listener parses the message, finds the matching function and passes it `event.payload`. The handler logs "Recording ready: Weekly Team Sync" and hands over `recording_files`, whose entries can carry `id`, `meeting_id`, `recording_start`, `recording_end`, `file_type` (for example `MP4` or `TRANSCRIPT`), `file_size`, `download_url` and `status`. The same `payload.object` also holds `id`, `uuid`, `host_id`, `topic`, `start_time`, `duration`, `total_size` and `recording_count`. An event name with no entry in the map is only logged as unhandled.

The plugin's full example registers five more handlers. On `meeting.created` it notifies a calendar service. On `meeting.started` it sets the meeting status to `'in_progress'`, and on `meeting.ended` it sets `'completed'` and calculates attendance. Attendance is tracked on `meeting.participant_joined`, and `user.created` sends a welcome email.